Before his startup commits to tuning a model through a chat with Claude, a technical founder wants to know precisely which training operations Claude would have available, from choosing a model to checking on a run.

The Adaption plugin for Claude, listed in the Claude marketplace, has five fine-tuning tools:

- `list_training_models`
- `recommend_autoscientist_hyperparameters`
- `create_autoscientist_run`
- `get_autoscientist_run`
- `list_autoscientist_runs`

They correspond to the plugin's fine-tuning features: browsing available base models, getting recommended hyperparameters (training settings) for a dataset, and launching AutoScientist training runs and monitoring their progress. AutoScientist is the name that the plugin uses for these runs.

The founder can start the work with a request such as "Start fine-tuning on my adapted dataset and pick a suitable base model". Because training spends credits, it supports an estimate mode, so Claude can show the cost before a run launches.